**Where to mention Claude when a shared channel doesn't work**

A DM, or an internal Slack channel that belongs to just one workspace, is the place to take a request that Claude won't answer in a shared channel. Mention Claude there. If the original channel is shared with another company through Slack Connect, a second option is asking your admin to enable Claude in it. These are the usual Claude Tag fixes for Slack Connect and cross-workspace Enterprise Grid channels. They give way to an admin check when a private notice begins "Claude can't work with you in this conversation: it couldn't confirm".